**I blocked pings on one node. Am I done?**

*Sandbox pings were answered on our self-hosted Claude Managed Agents Kubernetes cluster, so I ran a single `iptables` command on one node. Anything else?*

Yes, several things. You need both the IPv4 and the IPv6 rule, on every sandbox node, and each node must run them again at every boot:

```bash
iptables -w -t mangle -I PREROUTING 1 -i veth+ -p icmp --icmp-type echo-request -j DROP
ip6tables -w -t mangle -I PREROUTING 1 -i veth+ -p ipv6-icmp --icmpv6-type echo-request -j DROP
```

Change `veth` to the prefix of the pods' interfaces shown by `ip link`; if they have a `master`, that name replaces `veth+`. Then ping one sandbox pod from another again and confirm `100% packet loss`.